A developer building a research assistant worries about a web page that carries hidden instructions. If her agent follows them, what stops it from connecting to a server of the attacker's choosing?

The Kubernetes tier (Tier 3, one pod per session) of the Claude Agent SDK hosting cookbook in `anthropics/claude-cookbooks` answers this at the network level, because the agent runs code the model decides to run. Two pieces work together. A NetworkPolicy blocks all outbound traffic from agent pods except to an egress proxy on port 443 and to DNS on port 53. The egress proxy forwards requests to `api.anthropic.com`. With both in place, a prompt-injected agent still can't reach arbitrary hosts.

This protection has a condition: the cluster's CNI, its networking plugin, must enforce NetworkPolicy. The cookbook also notes that the open DNS port leaves DNS tunneling as a residual exfiltration channel.